**Newbie here. I want Claude's review of a vendor proposal to rest on the proposal's own words. How should I structure the prompt?**

Split it into two numbered steps: quote extraction, then analysis. `{{PROPOSAL}}` is where your document goes.

```text
<proposal>
{{PROPOSAL}}
</proposal>

1. Extract exact quotes from the proposal that are most relevant to pricing and delivery dates. If you can't find relevant quotes, state "No relevant quotes found."

2. Use the quotes to analyze the pricing and delivery terms, referencing the quotes by number. Only base your analysis on the extracted quotes.
```

Step 1 includes a fixed phrase for the case where nothing relevant exists. Step 2 has Claude cite quotes by number and restricts the analysis to them. This quote grounding is recommended for long documents (over 20k tokens) and reduces hallucinations, though not to zero.